**Building a per-model config table for our Claude Messages API client. What goes in the "no thinking" column?**

Store the value for `thinking.type`, the request field that turns off thinking (the reasoning Claude does before answering). The Messages API has two off values, `"disabled"` and `"between_tools"`, and each row of your table gets at most one of them, because a model accepts one or neither and never both. Claude Haiku 5.5 and Claude Opus 5 take `"disabled"`, and Claude Sonnet 5.5 takes `"between_tools"`, all three at `high` effort or lower. Leave the cell empty for a model that always thinks, such as Claude Sonnet 5.6. To fill in other rows, read `capabilities.thinking.types` from the Models API. Sending a value whose `supported` is `false` returns a 400 error.